Librarian Amara Okoye oversees a search assistant for a university's course guides. Students complain that the useful passage does show up, but often last in the list, below weaker matches. Counting whether it was found at all hides the problem.

Mean Reciprocal Rank (MRR) @k, a retrieval metric in the Claude Cookbook's retrieval augmented generation (RAG) guide, is about ordering. It measures how well the system ranks relevant information and shows how quickly someone starting at the top of the results would find what they need. MRR ranges from 0 to 1. A score of 1 is perfect, meaning the correct result always comes first, and higher values indicate better ranking.

Amara can ask her developer to track MRR when changing the search. In the guide's recorded run, improvements including summary indexing and re-ranking raised average MRR from 0.74 to 0.87; absolute values will differ on current models.